Swapping each search result of over 2,000 characters for a single-line extract whenever the agent finished one task and began another cut 39% from Anthropic's long issue-triage run, though the 20-issue run gained little or nothing. Anthropic called this technique the prune, and it lived in the agent's application code. The result came from an earlier Claude model that has no preserved thinking. On Claude Fable 5.2, Claude Sonnet 5.5 and other models with preserved thinking, the same rewrite invalidates later thinking blocks and can lead to a 400 error, so it must be avoided there.